Following EFS instructions word for word can mislead a company that offers Enterprise Frontier Safeguards (EFS) to its customers through Amazon Bedrock. Several topics work differently there: which workspace to use, how storage gets configured, how Safety Cases (reports of possible misuse) are received, and how alerts about new Cases are set up. The mismatch exists because the EFS pages that the Bedrock platform guide points to were written for Claude Platform, so each of those topics needs its Bedrock counterpart.